# Decision Guide: Which CLAUDE.md Should Hold This Rule?

Claude Code takes project instructions from markdown files named `CLAUDE.md`. It looks for them in your home directory, at the repository root and in subdirectories, then merges what it finds from the broadest scope to the narrowest. Use these questions to place a new rule.

**Is the rule a personal preference that should follow you everywhere?**
Write it in `~/.claude/CLAUDE.md`. That file applies to all projects on your machine, which makes it the home for lines like "always suggest tests" or "I use pnpm, not npm."

**Does the rule describe the project as a whole?**
Put it in `<repo-root>/CLAUDE.md`. This is the main file, meant for the project's architecture, conventions and commands. Commit it to git so that everyone on the team benefits from it.

**Does the rule hold for only one module?**
Use `<subdir>/CLAUDE.md`. A repository whose `frontend/` code follows different conventions from its `api/` code can give each directory its own file. Keep the timing in mind: a subdirectory file is not loaded at session start. Claude Code loads it on demand, when Claude reads files in that directory.

| Rule | File |
| --- | --- |
| "Always suggest tests" (your own habit) | `~/.claude/CLAUDE.md` |
| How to build and test this repository | `<repo-root>/CLAUDE.md` |
| Conventions that apply only to `api/` | `api/CLAUDE.md` |

**Do you need all three?**
Usually not. Most teams get by with the project-root file alone.

**Would you rather not choose?**
During a session, ask Claude to "remember" the rule, and it appends the line to the right `CLAUDE.md` for you. To make the edit yourself, run `/memory`, which opens the file for direct editing.